**Briefing: How What If the Detective Built This Says It Works**

**What it is.** What If the Detective Built This is a plugin offered through the Claude marketplace on claude.com, with authorship credited to Lex. Its stated job is establishing what really happened before anybody takes action.

**What it contains.** The listing shows a skill, `what-if-the-detective-built-this`, whose description reads in part: "Use to investigate suspicious results before approving a payment or acting on a claim."

**Three working commitments.** Among the contents of the plugin's review, the listing names three items about method rather than about evidence sources. All three are the listing's own claims.

- *Inspectable, reversible means.* The listing's phrase is "plain means you can inspect and undo instead of a black box." The user is meant to be able to look inside the means used and to reverse them.
- *A check matched to each threat.* For every threat already known, the listing describes "one small prepared check."
- *Rules that survive time pressure.* The listing speaks of "the standing rules held under the deadline," meaning that a deadline does not suspend them.

**When it applies.** The skill is described for the point before a decision is final, when a payment has not yet been approved or a claim has not yet been acted on and the results behind it look suspicious.